The job-search-automation skill, part of the Recruiter BFF job search plugin in the Claude marketplace, sets up reminders and scheduled scans. It also explains what a fully automatic job search would take. The skill is used when the user says things like "remind me," "check in with me on Mondays," or "set up reminders."